To reach the quinbook ticketing system, Claude goes through the quinbook API, and an MCP server is the piece that exposes that API as tools. Some of those tools read data and others write it. In the Claude marketplace, this MCP server is offered as the Quinbook plugin.